# Runbook: letting an unattended role-sync job manage Claude Console admins

This runbook covers an automated job that copies members and roles, admins included, from an identity provider into a Claude Console organization through the Admin API.

**1. Confirm that the exception is needed.** Changing a role (`POST /v1/organizations/users/{user_id}`) and removing a member (`DELETE /v1/organizations/users/{user_id}`) are sensitive actions. Out of the box, API keys of every type are refused for them, and the normal credential is an access token with the `org:admin` scope. A token from a federation rule can't manage admins, however, even with that scope. An automated job that has to manage admins is one of two cases that the API key exception exists for. The other is a tool that can't send an access token.

**2. Weigh the exposure.** The exception gives the same power to whoever finds a leaked key. A stranger holding a Console Admin API key could send themselves an admin invitation, and they would remain in the organization after the key is deleted.

**3. Review the job's logic.** A sync job whose credential can manage admins can also remove them or strip their admin role.

**4. Enable the setting.** An admin opens platform.claude.com/settings/security in the Claude Console and turns on **Allow API keys to perform sensitive actions**. If the job uses a personal key or service account key, the linked account must be an admin too.

**5. Plan the reversal.** When the job is retired and nothing else relies on the exception, switch the setting off.